Two questions land on the tech lead of an occupational-health software firm in one afternoon. A developer asks whether a Claude product that a forum post called "zero retention" really is. An administrator asks how Claude Enterprise must be configured for patient data.

Each question has its own authority. For the most up-to-date information on which Claude products and features are eligible for zero data retention (ZDR), the firm refers to its contract terms or contacts its Anthropic account representative. For HIPAA, the full HIPAA Implementation Guide, which covers Claude Enterprise and configuration requirements, is in the Anthropic Trust Center at https://trust.anthropic.com/resources. The lead sends the developer's question to the account representative after checking the contract, and points the administrator to the guide.